`/invite @Claude` is the Slack command that adds Claude Tag to a channel. Claude Tag is Claude acting as a member of the team's Slack workspace. Open the channel you want Claude in, type the command into its message box, and Claude is added there so that it can be tagged.

```
/invite @Claude
```